`DlpWebhookBlockedError` tells a Claude Enterprise administrator that the Inference hooks endpoint URL, the address of the AI security server, either couldn't be parsed or isn't `https://` on port 443. Nothing was sent, and the circuit breaker that stops enforcement ignores it. Its counterpart, `DlpWebhookDisallowedAddressError`, flags a URL whose host is an IPv6 address, `localhost`, or a private or internal IP address, and that error does count toward the breaker unless shadow mode (non-blocking verdicts) is active. A hostname that merely resolves to such an address produces a transport error.